Claude Code was used by HubSpot teams during the company's 2025 rebranding to accelerate a frontend migration. According to Anthropic's HubSpot case study, the migration would otherwise have required months of manual work. The project is offered there as an example of how engineering changed at HubSpot, where migrations had previously taken up significant engineer hours.